**Q: Which Microsoft Foundry setting keeps Claude inference inside the US, and does it work with `claude-opus-5-6`?**

The setting is **Region scope**, found in the deployment's custom settings in the new Foundry portal. Selecting **Data Zone** creates a US Data Zone Standard deployment, a type that keeps inference within the United States. That choice applies only when the deployment is hosted on Azure.

Claude Opus 5.6 (`claude-opus-5-6`) can't use it, because that model is hosted on Anthropic only. For a US Data Zone deployment, or for Azure hosting in general, pick a Claude model that is hosted on Azure, select the **Model version** labeled with Azure hosting, and then set Region scope to Data Zone.